**Reading a tool name in Agent SDK output**

A run of the Python agent-sdk-workshop guided demo prints tool calls such as this one:

```
→ calling mcp__research__get_company_financials(company='Tinplate Merchant Systems')
```

The name has three pieces. It opens with the prefix `mcp`, continues with `research`, the key under which the server was registered in `mcp_servers`, and ends with `get_company_financials`, the tool's own name. An entry in `allowed_tools` uses that identical string. This is the Claude Agent SDK's naming pattern for tools from registered servers: `mcp__<server name>__<tool name>`.